Running `ant auth status` answers one question about the Anthropic CLI: of the credentials it could use for the Claude API, which source and which profile won. Its job is to report. The exit code is not a health check, so scripts shouldn't branch on it to decide whether authentication is working. Read the output instead, for example to see whether an exported `ANTHROPIC_API_KEY` or a stored login profile is in effect.